**Smoke test that hits Security posture on every deploy: any side effects?**

*I'd like our deploy pipeline to confirm that a Compliance Access Key works by calling the Compliance API's Security posture endpoint. What would each run leave behind?*

At most, one activity record. `GET /v1/compliance/organizations/{organization_id}/security_posture` evaluates the organization's security controls and returns them, but it saves no result and ends no attestation.

The record is a single `compliance_api_accessed` activity. It is written when the request uses a key for the parent organization, or a key for a single organization on Claude Enterprise, and passes the key, scope, and version checks with no query parameter. A working smoke test meets those conditions, so expect one activity per run. The endpoint also has a lower rate limit than the shared Compliance API limit, and using up either returns 429.